**Q: I want Claude's Slack costs per channel. If the channel field is null in the Claude Enterprise cost report, does that just mean the usage wasn't from Slack?**

Not necessarily. In `GET /v1/organizations/analytics/cost_report`, `slack_channel_id` identifies the Slack channel the usage originated from, and it is populated only when `slack_channel_id` is in `group_by[]`. With that grouping, null has three possible causes: the usage happened outside Slack, it was Claude Tag (Claude in Slack) usage that has no channel recorded, or it was recorded before channel attribution was enabled. A null row can therefore include some Slack spend.

This legacy endpoint is available on Claude Enterprise plans with a `read:analytics` API key. For a new integration, use `GET /v1/organizations/analytics/cost`.